Sometimes a Rust program already holds a file's contents in memory, with no path to read from. The Claude Files API can still receive it: supply the bytes together with a filename such as `"report.pdf"`, then declare the MIME type through `content_type()` just as for a disk upload made with `Upload::from_path`. The Anthropic Rust SDK constructor for this case is `Upload::from_bytes`.

```rust
use anthropic::Upload;

let upload = Upload::from_bytes(bytes, "report.pdf")
    .content_type("application/pdf");
let file = client.files().upload(upload).await?;
```